Existing agent sessions, and not only new ones, can stop when a workspace turns off Anthropic Human Review, the process in which approved Anthropic reviewers examine what automated safety monitoring finds. Sessions in Claude Managed Agents can still run under certain conditions. One capability has no such exception and stays unavailable in every workspace with the review off: Claude Managed Agents dreams.